# How to Build a Request for a Past Zoom Meeting Instance in Node.js

These steps combine patterns from the API Architecture reference in the Zoom Plugin for Claude.

**1. Obtain an access token.** The reference's `getZoomClient(accountId, clientId, clientSecret)` example POSTs to Zoom's token endpoint. The `Authorization` header uses the Basic scheme with the base64 form of `clientId:clientSecret`, and the body is form-encoded:

```javascript
const credentials = Buffer.from(`${clientId}:${clientSecret}`).toString('base64');

const tokenRes = await fetch('https://zoom.us/oauth/token', {
  method: 'POST',
  headers: {
    'Authorization': `Basic ${credentials}`,
    'Content-Type': 'application/x-www-form-urlencoded'
  },
  body: `grant_type=account_credentials&account_id=${accountId}`
});
```

**2. Pick the right identifier.** A past meeting instance is fetched by its UUID, the identifier of one specific occurrence. The UUID is also what you use for the recordings of a specific session or a report on a specific occurrence. The numeric Meeting ID is the choice when you want a scheduled meeting instead.

**3. Encode the UUID.** Apply `encodeURIComponent` twice when the UUID starts with `/` or contains `//`, and once otherwise:

```javascript
function encodeUUID(uuid) {
  if (uuid.startsWith('/') || uuid.includes('//')) {
    return encodeURIComponent(encodeURIComponent(uuid));
  }
  return encodeURIComponent(uuid);
}

const meetingUUID = '/abcABC123==';
const url = `https://api.zoom.us/v2/past_meetings/${encodeUUID(meetingUUID)}`;
```

Because this example UUID has a leading slash, the function takes the double-encoding branch.

**4. Port it if needed.** In Python, the reference imports `quote` from `urllib.parse` and expresses the double case as `quote(quote(uuid_str, safe=''), safe='')`, with a single `quote(uuid_str, safe='')` for all other UUIDs.